When choosing a URL filter for Claude Platform's web fetch tool, consider tools that may join the request in the future. With `"except"`, a newly added tool's results supply fetchable URLs, whereas `"only"` leaves the new tool out. Either way, the request errors unless each listed name exists in `tools` and is of the right kind: client tools under `client_tool_results`, server tools under `server_tool_results`. Filters inside `url_sources` list those tools as `tool_reference` objects.

```json
{
  "client_tool_results": {
    "type": "only",
    "tools": [{ "type": "tool_reference", "name": "run_code" }]
  }
}
```